A technical writer, Tomasz, has an agent that reorganizes a documentation folder and also updates a shared snippets folder stored elsewhere on disk. Changes in the first folder go through without a prompt, while changes in the second keep asking for approval.

His agent uses the Claude Agent SDK's `acceptEdits` permission mode, where auto-approval covers only paths inside the working directory or a directory that the application adds. Tomasz adds the snippets folder with the `add_dirs` option in Python. The TypeScript equivalent is `additionalDirectories`.

Within that scope, the mode auto-approves two groups of operations:

* File edits made with the Edit, Write, and NotebookEdit tools
* The filesystem commands `mkdir`, `touch`, `rm`, `rmdir`, `mv`, `cp`, and `sed`

Exceptions remain: writes to protected paths, removals of recognized critical paths, and some forms of `touch` aren't auto-approved.